To get a seating spreadsheet out of Claude, a theater's box-office tool tells it to print the whole file, then rebuilds the file from that text in Go. The developer wants the real file instead.

Files that Claude writes through code execution, or through an Agent Skill, are retrieved in two steps with the Anthropic Go SDK. The result blocks list them in `b.Content.Content`, one `FileID` each, so the first step collects the ids. The second calls `client.Files.Download` once per id.

```go
var fileIDs []string
for _, block := range response.Content {
    switch b := block.AsAny().(type) {
    case anthropic.BashCodeExecutionToolResultBlock:
        if b.Content.Type == "bash_code_execution_result" {
            for _, output := range b.Content.Content {
                fileIDs = append(fileIDs, output.FileID)
            }
        }
    case anthropic.CodeExecutionToolResultBlock:
        for _, output := range b.Content.Content {
            fileIDs = append(fileIDs, output.FileID)
        }
    }
}

for _, id := range fileIDs {
    file, err := client.Files.Download(ctx, id, anthropic.FileDownloadParams{})
    if err != nil {
        log.Fatal(err)
    }
    // copy file.Body to its destination here
    file.Body.Close()
}
```

Each `file` is an `*http.Response`, with the contents in `file.Body`.